**How do I switch a C# Anthropic client from a key to a token? Sometimes I see `ApiKey = null` first, sometimes not, and I can't tell the rule.**

In the C# SDK v13 it depends on where you make the change. When editing `ClientOptions` that you built yourself, set the old credential to `null` before assigning the new one; otherwise you're setting a second credential, which throws an `ArgumentException`. Inside a `WithOptions` modifier, the credential you pass replaces the client's, whichever kind it was, so `AuthToken = token` needs no `ApiKey = null` beside it. One exception matters: the cloud platform clients (Bedrock, Bedrock Mantle, Foundry, Google Cloud, AWS and `AnthropicVertexClient`) in releases that depend on v13 ignore an `ApiKey` or `AuthToken` set through `WithOptions`.